**What files get created when I start a new investigation with the employment-legal plugin?**

Three YAML files, all in one folder per matter. The internal-investigation skill in the employment-legal plugin of Anthropic's claude-for-legal GitHub repository tells Claude that opening a new matter (Mode 1, Step 2) means creating these:

```
~/.claude/plugins/config/claude-for-legal/employment-legal/investigation-[matter-slug]/log.yaml
~/.claude/plugins/config/claude-for-legal/employment-legal/investigation-[matter-slug]/sources-checklist.yaml
~/.claude/plugins/config/claude-for-legal/employment-legal/investigation-[matter-slug]/documents-reviewed.yaml
```

`[matter-slug]` stands for the matter's slug, the short identifier that also appears in the log's `matter_slug` field. `log.yaml` is the investigation log, `sources-checklist.yaml` lists the sources to gather and is generated from the investigation type, and `documents-reviewed.yaml` tracks document review. This step follows the intake questions of Step 1, and Mode 1 is triggered by `/employment-legal:investigation-open`.